During a busy morning, Amara's booking service for a fitness-class company starts getting refusals and server errors back when it tries to create meetings. Her code currently gives up on the first failure, and instructors end up without links. She wants to know what the service should do instead.

The high-volume meeting pattern in the Zoom plugin, a partner-built Claude plugin, gives one fallback for a `429` or `5xx` response from the Zoom REST API: "retry with jitter, then queue for delayed retry." The handling has two stages in that order. First the service retries with jitter, which means adding random variation to the timing of retries. After that, the request goes onto a queue for a delayed retry, so it is kept rather than dropped. The plugin's architecture includes an Outbox/Queue on the command path and Retry Workers under recovery.